A freelance photographer generates her client proposals as Word documents from a Node.js script and wants the reader to click a word and land on a website. With the `docx` JavaScript library, that takes an `ExternalHyperlink` placed inside a Paragraph's `children`. The `docx-js.md` tutorial in the resume-generator demo of anthropics/claude-agent-sdk-demos gives this example:

```javascript
new Paragraph({
  children: [new ExternalHyperlink({
    children: [new TextRun({ text: "Google", style: "Hyperlink" })],
    link: "https://www.google.com"
  })]
}),
```

The visible words live in a `TextRun` with `style: "Hyperlink"`, and the destination address goes in `link`. She keeps the same shape, replacing the text "Google" and the URL with her own wording and web address.